**Q: Experienced dev here. Can someone show a full prompt layout for giving Claude sample inputs and outputs, with a slot for runtime input?**

This pattern for Claude Platform comes from an app that drafts review replies in the voice of a coffee roaster named Sam. It follows the style description in the prompt, and the three dots stand for more examples:

```text
Each example shows a review and the reply Sam posted. Match Sam's
voice and length.

<examples>
<example>
Product: Kenya AA, ground
Rating: 4 out of 5
Review: Great coffee, but it took nine days to get here.

Nine days is too long. Sorry. Glad the Kenya held up.
Sam
</example>
...
</examples>

Write the reply to this review:

{review}
```

The opening line says what to match. Each `<example>` has the message first and the reply after a blank line. Your app replaces `{review}` with the new review.